A contract-review engineer named Tomás wants an agent to save its results and reach an outside data connector. His first idea is to hand those abilities to the top-level agent in one of the claude-for-legal repository's managed-agent cookbooks.

The repository's CLAUDE.md rules that out. In these cookbooks the orchestrator, defined in `agent.yaml`, gets local-only tools: `read`, `grep`, `glob` and `agent_toolset`. MCP tools and write tools belong to specific subagent leaves, the agents defined in `subagents/*.yaml`. Tomás therefore grants the write tool and the MCP tool to the particular subagent that needs each one and leaves the orchestrator's list local.

CLAUDE.md names this as one of two cookbook rules that `scripts/lint-tool-scope.py` enforces, so that orchestrators do not over-grant tools. He runs the script before opening a pull request:

```bash
python3 scripts/lint-tool-scope.py
```